**Postmortem: an Activity Feed export that stopped early**

*Summary.* A script that copied older entries from the Compliance API Activity Feed (`GET /v1/compliance/activities`, the newest-first record of an organization's activity) exited cleanly while activities remained unread.

*What the script assumed.* It sent no `limit`, so each response was capped at the default of 100 activities (the parameter accepts up to 5,000). The author treated any page with fewer than 100 items as the final one.

*What the response said.* The body of each response puts the activities in `data` and adds three paging fields beside it: `has_more`, `first_id`, and `last_id`. On the page where the script quit, `data` was short but `has_more` was `true`. The feed allows this: a page may hold fewer than `limit` activities while more remain, and only `has_more: false` marks the end.

*Second defect.* The script saved `last_id` as its cursor (its position marker) before it wrote `data` to storage. A crash between those two steps would have skipped a page on resume.

*Fix.* The loop now follows the backfill pattern:

1. Begin at the stored cursor, or leave `after_id` out on a first run.
2. Store the page, then send its `last_id` as `after_id` to get the next, older page.
3. Repeat until `has_more` is `false`.
4. Persist the final `last_id` once every page that it covers is in storage.

*Review notes.* Going back one page uses `first_id` as `before_id`, and a request may set `after_id` or `before_id` but never both. Activities that share a `created_at` value are ordered by activity ID.